Mei asks Claude to draft a neighborhood association handbook, and while it works she notices lines wrapped in square brackets and one line showing only "…". Nothing is broken. In Claude Docs these are placeholders: sections Claude hasn't written yet in a doc it is still filling in. A placeholder shows as a line of text in square brackets, or as an ellipsis (…) when it has no text yet. If Mei decides the handbook doesn't need one of those sections, she selects the placeholder and presses Backspace to delete it, on Mac or Windows. If she wants to write something of her own underneath, she selects it and presses Return (Enter on Windows) for a new line below it.